**Shift+Enter in iTerm2, WezTerm, Ghostty and Kitty**

Shift+Enter was changed in Claude Code 2.1.0, released on January 7, 2026, to work out of the box in four terminals: iTerm2, WezTerm, Ghostty and Kitty. In those terminals, users did not have to modify their terminal configs for the key combination to function. The change named only these four terminals.